Between deliveries, a courier manages everything on his Android phone, including the Claude subscription he bought there. The subscription is still running, and he wants a refund without a long back-and-forth.

For an active subscription purchased on Claude for Android, the Claude Support team handles the request, and it has to check refund eligibility before assisting with a refund. The useful move is to provide any relevant details upfront, in his first message, so the team can help with the request. He shouldn't treat the refund as automatic: payments for Claude plans are non-refundable except as expressly provided in Anthropic's Consumer Terms of Service or where required by law, and the eligibility check comes first.